**Why would an identical set of Agent Skills matter for prompt caching? I thought only my own system text got cached.**

The Skills are part of the system prompt too. Agent Skills are folders of instructions, scripts and resources that you list in the `container` parameter of a Claude Messages API request. The platform renders the listed Skills into the system prompt in a fixed order. Two requests carrying the same list therefore produce the same cacheable prefix, and changing the list breaks the cache.

For the best caching performance, hold two things steady from one request to the next: which Skills appear in the list, and the order you send them in. Defining the list once as a constant and reusing it covers both.